**Claude Tag's Slack search across public channels**

Claude Tag's Slack search covers the public channels in the workspace, so from your own channel you can ask about another public channel by name:

```text
@Claude summarize the last week of #product-feedback and pull out anything about the export flow.
```

Search has a limit, though. To read a channel's full history, and not just what search finds, Claude must also be a member of that channel. The answers stay in your channel, where later sessions read them.